Before delivering a finished discounted cash flow valuation, Claude is asked to validate it on four points: implied EV/EBITDA against the median of comparable companies, implied P/E against that peer median, the share of enterprise value that terminal value accounts for, and the valuation's implied growth against the peers' growth rates. These checks make up Step 4, Cross-Check Valuation, of the DCF command in the financial-analysis plugin of Anthropic's GitHub repository anthropics/financial-services.